**Choosing how Claude Code signals a finished task or waiting prompt**

When a task finishes or a permission prompt needs attention, Claude Code picks its way of alerting the user from one string value, which is `"auto"` unless changed. The same choice governs a mod's notifications. Users can adjust it through the **Local notifications** row in `/config` or write it into any settings file, for example `~/.claude/settings.json`. The key to write is `preferredNotifChannel`.